Cox Communications is described in a Claude customer case study, dated June 29, 2026, as the largest private broadband provider in the United States. It has 15,000 employees and six million customers, and its fiber network reaches roughly 12 million homes and businesses. Its commercial business sells broadband, wireless and connectivity to companies of every size. The company set out to rebuild its marketing and selling with Claude and with Accenture, its strategic transformation partner.